**Valid key, wrong scope, 403 from the Compliance API. Does that count toward the limit?**

Usually, yes. When a key authenticates but lacks the scope that the endpoint requires, the request consumes one unit of rate-limit quota before the Compliance API returns the 403. A job that loops on such a 403 therefore drains the shared budget of 600 requests per minute that every key under your parent organization draws on.

The Security posture endpoint works in the opposite order. It checks the scope before the rate limit, so a scope 403 from that endpoint uses no quota.

Retrying won't clear the error in either case. Create a key that carries the missing scope, then resend the request.